When a request for eligibility list versions fails with HTTP 503, read `error.details.error_code` in the response body. Beyond the general HTTP errors shared by every Claude API method, `GET /v1/user_profiles/eligibility_lists` (the beta List Eligibility Lists endpoint, open to platforms Anthropic has approved) documents one code of its own for that field. That code, paired with status 503, is `authorization_check_unavailable`.